After tuning a prompt for a moving company's packing checklist in the terminal, Bashir has to hand the same request to a colleague as a raw JSON body. He copies the option names across literally and notices that they don't look like the colleague's examples.

The flags of `ant messages create`, a command in Claude Platform's `ant` CLI, match fields of the Messages API body, with two spelling differences:

- `--model` corresponds to `model`.
- `--max-tokens` has a hyphen, while the field `max_tokens` has an underscore.
- `--message` is singular and is given one object with `role` and `content`, while the body has a plural `messages` array.

His command:

```bash
ant messages create \
  --model claude-opus-5-6 \
  --max-tokens 1000 \
  --message '{role: user, content: "List what to pack last."}'
```

The equivalent body for `https://api.anthropic.com/v1/messages`:

```json
{
  "model": "claude-opus-5-6",
  "max_tokens": 1000,
  "messages": [{"role": "user", "content": "List what to pack last."}]
}
```